An analyst named Lucía keeps a hand-edited spreadsheet of which libraries each of her team's Claude API environments lists, and she no longer trusts it. She needs to confirm that one environment includes pandas.

The beta Get Environment endpoint (`GET /v1/environments/{environment_id}`) returns the environment's configuration. In its example response for a cloud environment, `config.packages` has `"type": "packages"` and a separate array for each of six package managers:

```json
"packages": {
  "apt": [],
  "cargo": [],
  "gem": [],
  "go": [],
  "npm": [],
  "pip": [
    "pandas",
    "numpy"
  ],
  "type": "packages"
}
```

Only `pip` has entries in that example; `apt`, `cargo`, `gem`, `go` and `npm` are empty arrays. Lucía fetches her environment and looks for `"pandas"` in `config.packages.pip`.